**Summary stats tell me `v2` beat the baseline. How would the analyzer know what the model did differently?**

By reading transcripts. In the `/claude-api hillclimb` loop, the analyzer studies traces between rounds, and each round keeps one file per case and rep. It can therefore diff matching files, such as `baseline/traces/case_17_rep0.json` against `v2/traces/case_17_rep0.json`, and see exactly what behavior changed.

Each file is the verbatim conversation, a JSON list of `{role, content, thinking?, name?}` turns:

```json
[ {"role": "system", "content": "..."},
  {"role": "user", "content": "..."},
  {"role": "assistant", "content": "...", "thinking": "..."} ]
```

`role` is one of `system`, `user`, `assistant`, `tool_call` or `tool_result`. Traces are saved for every case, but the analyzer is handed only the train ones.